Mr. Okafor runs a coding club whose members range from 16 to 20 years old. Several of them have written Model Context Protocol (MCP) servers and want to share them in the central community catalog.

The Terms of Service of the official MCP Registry (currently in preview) set who may take part. A person must be at least 18 to access or use it, which excludes the younger members. The adults must not be legally barred from using it, and they must log in through a method approved by the Registry maintainers, which may involve third-party software.

Their use must also comply with applicable law and third-party rights, including import and export of data or software, privacy and intellectual property. It must not encourage or promote illegal activity or the violation of third-party rights or terms of service.